The smallest web search setup in Python has just two keys on the tool. A developer who wants `claude-opus-5-6` to be able to look up current information through the Claude Messages API supplies a `type` of `web_search_20250305`, the basic version, and a `name` of `web_search`. Adding `"max_uses": 5` to that dictionary would limit the turn to five searches, but the request is valid without it.

```python
client = anthropic.Anthropic()

response = client.messages.create(
    model="claude-opus-5-6",
    max_tokens=4096,
    messages=[{"role": "user", "content": "What's the weather in NYC?"}],
    tools=[{"type": "web_search_20250305", "name": "web_search"}],
)
print(response)
```